`content_block_start` opens a text block in a Claude Messages API stream with an empty `text` string. The text then arrives through `content_block_delta` events of type `text_delta`, and `content_block_stop` ends the block. All three use the same `index`, the block's position in the final `content` array. The `data` payloads for the reply "Hello!" are:

```sse
data: {"type": "content_block_start", "index": 0, "content_block": {"type": "text", "text": ""}}
data: {"type": "content_block_delta", "index": 0, "delta": {"type": "text_delta", "text": "Hello"}}
data: {"type": "content_block_delta", "index": 0, "delta": {"type": "text_delta", "text": "!"}}
data: {"type": "content_block_stop", "index": 0}
```